**Local MCP servers and desktop extensions in Claude Desktop**

The Model Context Protocol (MCP) is an open protocol for integrating applications built on large language models with external data sources and tools. A local MCP server is one installed on the user's own computer, and Claude Desktop installs and manages such servers through desktop extensions.

A desktop extension is a package, a file ending in .mcpb, that installs with a single click. It takes the place of configuring JSON files by hand and managing dependencies yourself. Adding a local MCP server to Claude Desktop this way takes about as little effort as adding an extension to a web browser.

The server inside an extension can be a Node.js server, a Python server or a binary. Claude Desktop ships with its own Node.js environment, so a person installing a Node.js-based extension does not need to install Node.js first.

The directory inside Claude Desktop lists tools that Anthropic has reviewed. To reach it, open Settings > Extensions and click "Browse extensions". Pick a tool, click "Install", and fill in any settings that the extension requires, such as an API key. After that, the extension is available in conversations automatically, with no further activation step.